Ready, the Kubernetes pod status, has a specific meaning on a Helm install of a Claude Enterprise MCP tunnel: a Ready pod is connected to Anthropic. The engineer uses it when replacing a leaked connect token. After applying the change that brings in the new token, wait for two conditions. No old pod is left, and each new pod is Ready.